**The sign to try a workflow**

A workflow, several requests to Claude run in an order the developer's code sets, is worth trying when a single Messages API request keeps trading one fix for another. The pattern looks like this: a fix for one kind of input makes another kind worse. For example, a developer adds refund rules to the prompt for support tickets, and the replies to technical questions get worse. It is one sign that a single request isn't enough.